`subStandards` is an array in the results of `find_standard_statement`, the Learning Commons Knowledge Graph tool for looking up academic standards. When a returned standard has children, they appear in that array. The `k12-lesson-plan-creation` skill in anthropics/k12-teacher-skills does not fix which level to use. It has Claude take whichever is most relevant to the user's request, either the standard itself or one of its sub-standards.